**Q: Am I right that the hiring-screener skill isn't supposed to count typos or a gap in work history against an applicant if my criteria don't mention them?**

That's correct. The hiring-screener skill in Anthropic's small-business plugin tells Claude not to score anything that the rubric, the role's list of scoring criteria, does not name. Its example of bad handling is a note reading "two-year gap 2022-2024, and the resume has several typos," where neither item is in the rubric and both moved the ranking. The skill gives three reasons for the rule: several such factors are unlawful, all of them are noise, and the owner cannot see it happening because the score looks the same either way.